An HR software developer, Gabriel, is labeling the instruction bundles that his MCP server gives Claude. His drafts include `Onboarding_Checklist`, `exit--interview`, and a catch-all called `anthropic-skills`.

The bundles are skills served with Skills over MCP, and all three labels break the rules for `frontmatter.name` in a `skills/list` entry. The name must be 1 to 64 lowercase letters, digits, and single inner hyphens. That excludes the capitals and underscore in the first draft and the double hyphen in the second. The name must also match the last folder in the entry's `uri`, so `onboarding-checklist` pairs with `skill://onboarding-checklist/SKILL.md`.

The third draft carries the most risk. `anthropic-skills` is reserved, and Claude can hide all of a server's skills if one of them has that name. Gabriel renames it and uses `exit-interview` for the second.